**Does 404 prove a project file was removed?**

*My audit script marks a file "deleted" whenever the Compliance API returns 404 for its ID. An engineer insists one of those files is still in her project.*

She may well be right if the project is in the new projects experience (`is_coordinated` is `true`). In those Claude Enterprise projects, each save gives a file a new ID, and the previous ID returns 404 from then on. The status code tells you the ID is outdated, not that the file is gone. Before recording a deletion, call List project attachments for the project again and take the file's current ID from the result.